An `@` file reference in Claude Code brings more into context than the named file. It also adds `CLAUDE.md` from the directory that holds the file and from that directory's parents. For a prompt such as "Explain the logic in @src/utils/auth.js", that means a `CLAUDE.md` in `src/utils`, and any in the directories above it, enters the context as well.